**"Unknown named parameter $model" when streaming with the Claude PHP SDK**

*Q: This call throws `Unknown named parameter $model`. Is `model` spelled differently in PHP?*

```php
$stream = $client->messages->createStream(
    model: 'claude-opus-5-6',
    maxTokens: 64000,
    messages: [['role' => 'user', 'content' => 'Write a haiku']],
);
```

The spelling is right; your installed SDK is too old. In v0.4.0 and earlier of the Claude PHP SDK, the method took a single `$params` array, so passing named parameters produces exactly that error. Named parameters such as `model:`, `maxTokens:` and `messages:` work from v0.5.0 onward. Upgrade the package with Composer:

```
composer require "anthropic-ai/sdk"
```

Once you are on v0.5.0 or later, the `createStream` call you posted has the correct shape.